**Typing a password during a task without putting it in the conversation**

When a site asks for a password or one-time code partway through a task, the user can supply it without writing it to Claude. Claude Desktop on third-party (3P), from version 20.3155.0 onward, takes the typed value, holds it in memory only, enters it on the site, and doesn't pass it to Anthropic. One gap is left open, because a site that shows the entered text back on the page may let Claude read it. The feature that handles this is called the secure sign-in form, and Claude shows it in tasks.